Anthropic's performance-report skill, part of its Marketing plugin, advises documenting all marketing tests and their results regardless of outcome. It also says to share learnings across the team, on the grounds that failed tests are valuable information. On tests that confirm the status quo, the skill holds that they are not failures, because they build confidence in the current approach.